**A solo marketer who writes every brief from a blank page**

Tomás is the only marketer at a small logistics startup. On Monday he needs a write-up on a competitor, on Wednesday a plan for a launch campaign, and he starts both from an empty document.

The Marketing plugin for Claude gives him prepared starting points. It bundles skills for drafting content, planning campaigns, holding brand voice and reporting on performance. Two of them match his week. `/competitive-brief` is already structured to read a competitor's public materials against his company's positioning and write the comparison brief. `/campaign-plan` takes a goal and drafts the campaign brief from it.

Tomás adds the plugin in Claude, then runs the skill that suits the task. If an admin manages plugins for his organization, the plugin may not be available to him yet; a competitive comparison can still be done in Claude Cowork with a plain prompt.